**Normal and abnormal `404` responses from the transparency log**

`404` has two expected causes in the Access Transparency transparency log (beta). Every endpoint returns it until the organization's first Access Transparency event creates the log, and `axt-verify` exits `3` meanwhile. An inclusion proof request returns it for an event served just before a covering checkpoint was published, so retry shortly. Escalate when endpoints still return `404` more than a few days after the Activity Feed first shows such an event, with or without `transparency_log_leaf_index`, or when a proof is still unavailable a day later.